**Plugin install scopes in Claude Code**

Install scope determines where a Claude Code plugin is enabled and for whom. A plugin is a directory of components such as skills, agents, hooks, and MCP servers. There are three scopes:

- **User scope**: enabled for you in every project on this computer.
- **Project scope**: enabled for everyone who works in the repository.
- **Local scope**: enabled for you in that repository only.